Farah, a freelance web developer, wants Claude Code to work unattended on a client's site overnight, and she is listing what could end the run for good before morning.

Her tool is the `/goal` command, which keeps Claude working across turns until a completion condition is met. Claude Code clears an active goal when a turn fails on an error that she has to fix. Failures of this kind include:

- An exhausted credit balance
- A context overflow that auto-compaction couldn't clear
- A model that isn't available

Certain login failures also clear a goal when Claude Code manages its own credentials. In each case Claude Code prints a warning naming the cause, starting with `Goal cleared after an unrecoverable error`. Farah fixes the cause, then sets the goal again with `/goal <condition>`.